A browser tab stays open all day on the desk of a print-on-demand shop's developer, who refreshes it to see whether the agent preparing poster files has stopped. When one has gone quiet, she often cannot say whether it finished or got stuck.

Webhooks in Claude Managed Agents (beta) replace the refreshing. Anthropic recommends an alert for three situations: a session goes idle, a session reaches its budget (its cost cap), or a session terminates. The idle alert should be paired with a check of why the session went idle, which answers her finished-or-stuck question.

A second layer is optional. She can run her own offline review job on a schedule, reading the events of each session that went idle or terminated, so that every such transcript gets reviewed.